# Troubleshooting: a plugin archive download fails

These checks apply to Download Plugin Version Archive, `GET /v1/organizations/plugins/{plugin_id}/versions/{version}/content`, in Anthropic's Plugins API for Claude Enterprise organizations. The endpoint returns one Plugin Version's `.zip` file, and its optional `organization_id` query parameter names the organization to read.

**A 400 after sending `organization_id`.** Check the format. Two forms are valid: the organization's UUID and its `org_`-prefixed ID. A value that is neither returns a 400.

**A 404 after sending `organization_id`.** Look at the key first. Only a `read:org_audit` or `read:compliance_org_data` key created for all of a parent organization's linked organizations may name a child organization. With such a key, a 404 comes back if the target is not a child of the key's parent or if the Plugins API is not available there. With any other key, the only permitted value is the key's own organization, and any other organization returns a 404.

**No `organization_id` in the request.** A key that has no organization of its own must always pass the parameter.

**The path contains `latest`.** This endpoint does not accept it. Put a Plugin Version ID beginning with `pluginver_` in `version`, and confirm that `plugin_id` holds a Plugin ID beginning with `plugin_`.

**A 400 or 403 with a specific code.** Read `error.details.error_code` in the response body. The endpoint lists three values:

| Code | HTTP status |
|---|---|
| `cmek_key_disabled` | 400 |
| `cmek_key_network_blocked` | 400 |
| `sandbox_egress_restricted` | 403 |

The general HTTP errors that any API method can return are also possible.